**The client tool pattern for Resumable Messages, step by step**

Resumable Messages (beta, header `resumption-2026-10-08`) sets a three-step pattern for client tools, the tools that your application executes for the Claude API:

1. During a pause, return every complete `tool_use` block together with the turn's other complete blocks. Add no `tool_result` yet.
2. Once `stop_reason` is `tool_use`, execute the calls from all responses of the turn. Skipped calls are the exception and are not run.
3. Answer in a new `user` message that has one `tool_result` per executed call. That request still enables `resumption` but carries no token.